**Lab exercise: give Claude Fable 5.1 a file tool and answer its calls (Anthropic Python SDK)**

**Part 1: define the tool.** A custom tool has three fields: `name`, `description` and `input_schema`. Write one that takes a required string `path`. The type hints come from `anthropic.types.beta`, because this lab uses the beta endpoint.

```python
import anthropic
from anthropic.types.beta import (
    BetaMessageParam,
    BetaToolParam,
    BetaToolResultBlockParam,
)

client = anthropic.Anthropic()
FILES = {"README.md": "# demo"}
tools: list[BetaToolParam] = [{
    "name": "read_file",
    "description": "Read a UTF-8 text file from the working directory.",
    "input_schema": {
        "type": "object",
        "properties": {"path": {"type": "string"}},
        "required": ["path"],
    },
}]
```

**Part 2: make the request.** The `betas` value enables turn-scoped system messages, which are system entries in `messages` that the Claude API clears after a later user message. An agent loop uses them to repeat a reminder each turn.

```python
messages: list[BetaMessageParam] = [
    {"role": "user", "content": "Summarize notes.txt and README.md."}
]
response = client.beta.messages.create(
    model="claude-fable-5-1",
    max_tokens=16000,
    betas=["mid-conversation-system-clear-at-2026-08-21"],
    tools=tools,
    messages=messages,
)
messages.append({"role": "assistant", "content": response.content})
```

**Part 3: answer every call.** One response can hold several `tool_use` blocks. Visit each, read its arguments from `block.input`, and build a `tool_result` whose `tool_use_id` is `block.id`. The file `notes.txt` is absent on purpose: a failed call still receives a result, marked with `is_error`.

```python
tool_results: list[BetaToolResultBlockParam] = []
for block in response.content:
    if block.type == "tool_use":
        raw_path = block.input.get("path")
        path = raw_path if isinstance(raw_path, str) else ""
        if path in FILES:
            tool_results.append({"type": "tool_result",
                "tool_use_id": block.id, "content": FILES[path]})
        else:
            tool_results.append({"type": "tool_result",
                "tool_use_id": block.id,
                "content": f"File not found: {path}", "is_error": True})
messages.append({"role": "user", "content": tool_results})
```

**Check:** confirm that the number of results equals the number of `tool_use` blocks and that all of them travel in a single user message.